A freelance translator, Beatriz, mentioned to Claude some time ago that she worked mostly from Portuguese into English. Her work has since shifted toward Spanish, and she would like to see what Claude has kept about her and correct anything out of date. She also wonders whether she can stop Claude from remembering things at all.

All three controls are in one place: Settings > Your Claude. There a user can review Claude's memory, edit it, or turn it off. Memory is what Claude retains from one conversation to the next, and it is kept as separate entries, each filed under a category. Beatriz opens Settings, goes to Your Claude, reviews what is stored and edits whatever still describes her old language pair. If she prefers to work without the feature, she turns memory off in the same place.